`sshClientPath`, when it names a non-Microsoft OpenSSH client by absolute path for Claude Desktop on Windows, must point to an `.exe` file under Program Files or Program Files (x86), such as `C:\Program Files\Git\usr\bin\ssh.exe` from Git for Windows. With Claude Desktop 4.4212.0 or later, the path must still resolve to one of those two folders after every link and junction is followed. The exception is a per-user client under `AppData\Local`, which has its own setup and conditions.